**Who answered, and did every model refuse?**

Configuring a fallback for Claude Fable 5.2 with the beta `fallbacks` parameter does not guarantee an answer, since the fallback model may decline as well. A Messages API client learns that the entire chain declined when the final response has `"refusal"` in `stop_reason`. To find out which model wrote the returned message, it reads the top-level `model` field, for example with `jq -r '.model'`.